**My Android app gets a 401 from the Zoom Meeting SDK, and sometimes a complaint about the signature. Where would you look?**

The fast decision tree in the Meeting SDK Android preflight runbook, which ships with the partner-built Zoom plugin for Claude in anthropics/knowledge-work-plugins, treats 401 errors and signature errors together and points to three suspects. One is the claims in the backend signature, the Meeting SDK signature/JWT that your backend generates. Another is time skew, a mismatch between clocks. The third is an app credentials mismatch, where the app credentials are the Meeting SDK Client ID and Secret.